**Q: We already have a spending commitment with Anthropic. After we link billing in OpenArt, does that commitment cover everything we owe?**

Not everything. Linked billing (beta) lets a customer whose Claude Platform organization is billed directly by Anthropic link that organization in OpenArt, after which Anthropic bills the Claude usage in OpenArt. You can pay for that usage from an existing Anthropic commitment, or you can pay as you go. Two limits apply. Some credits can't be used with linked billing, and any subscription that OpenArt charges is billed separately from the Claude usage.